**Any platform gaps before I promise Resumable Messages to both our deployments?**

*One runs on Amazon Bedrock in AWS GovCloud, the other on Microsoft Foundry. I've been told support is the same everywhere.*

It differs. The Foundry deployment can use the beta, but the GovCloud one can't: Resumable Messages isn't available in AWS GovCloud on either Amazon Bedrock or bedrock-runtime.

| Platform | Status |
| --- | --- |
| Claude API | Beta |
| Amazon Bedrock | Beta, not in AWS GovCloud |
| Amazon Bedrock (bedrock-runtime) | Beta, InvokeModel only (not Converse), not in AWS GovCloud |
| Claude Platform on AWS | Beta |
| Claude Models on Google Cloud (Anthropic managed) | Beta |
| Claude Models on Google Cloud (Google managed) | Beta |
| Microsoft Foundry | Beta |

Any code on bedrock-runtime that calls Converse needs InvokeModel to use the feature.